In September 2025, a graduate student is still on a waitlist for Anthropic's browsing assistant. He has read that its defenses cut successful attacks by about half and wonders why that wasn't enough to open it to everyone.

Anthropic had set out its conditions on August 25, 2025, when it announced the Claude in Chrome pilot. Its mitigations had lowered the success rate of prompt injection attacks, where hidden instructions trick an AI into harmful actions, from 23.6% to 11.2% in autonomous mode. Before making Claude in Chrome more widely available, Anthropic said it wanted to do two things: expand the universe of attacks it was thinking about, and learn how to get the percentages much closer to zero. It planned to get there by understanding more about current threats as well as those that might appear in the future.